Scripts that administer a Claude organization through `client.beta.organization` or `ant beta:organization` kept those namespaces in the releases of September 30, 2026: `ant` CLI 1.37.0 and the SDKs for Ruby (1.75.0), PHP (0.53.0), Java (2.67.0), Go (1.77.0), C# (12.52.0), TypeScript (0.130.0), and Python (1.10.0). The same versions took the Admin API methods out of beta for compliance settings, customer-managed encryption keys, workload identity federation, service accounts, rate limits, API keys, workspaces, invites, members, and organization info. The non-beta homes for these calls were `client.organization` and `ant organization`.